# Two beta variants of the `role: "system"` message on the Claude API, compared

A mid-conversation system message is a `role: "system"` entry inside `messages`. It must follow a user message (or an assistant message ending in server-tool use), must be last or be followed by an assistant turn, and cannot be `messages[0]`. Two betas extend it.

| | Turn-scoped reminder | Per-message effort |
|---|---|---|
| Beta | `mid-conversation-system-clear-at-2026-08-21` | `mid-conversation-output-config-2026-07-01` |
| Fields | text content, `clear_at: "next_user_message"` | `content: []`, `output_config: {effort: ...}` |
| Replaces | injecting a reminder and deleting it later | changing top-level `effort` |
| Duration | one turn | later turns |

**Turn-scoped reminder.** It suits per-turn nudges in a tool loop and is offered wherever mid-conversation system messages are, by model and by platform. Once its turn has passed, it stays in the transcript cleared, free of input-token cost and still counted in the prefix. Because it cannot be cached, a `cache_control` marker on it draws a 400; mark the preceding user turn.

**Per-message effort.** A top-level `effort` change invalidates the messages cache, and this message avoids that. If it comes after a turn made up only of `tool_result` blocks, the new effort waits until a user turn with new input arrives. Supported models are Claude Fable 5.2, Claude Mythos 5.2, Claude Fable 5.1, Claude Mythos 5.1, Claude Opus 5, Claude Opus 5.6, Claude Opus 5.5, Claude Sonnet 5.6, Claude Sonnet 5.5, and Claude Haiku 5.5 with thinking on, subject to platform availability.

**Placement.** Standing alone, the effort message is accepted at any position, though it should go after everything already sent and then remain there. When it is adjacent to a system message with content, such as a reminder, the exemption ends and both must obey the rules listed at the top.